The `400` response from Update Bundle has three causes related to a Claude Tag Bundle's `instructions`. The text exceeds 10,000 bytes of UTF-8, counted in bytes and not characters. The text isn't empty yet has no visible character, such as only white space. Or it holds hidden characters, such as control characters, directional formatting characters, or runs of invisible characters. Tabs, line feeds, and carriage returns aren't hidden. When the text is identical to the stored instructions, the visible and hidden character checks are skipped. The Claude Tag API is in beta, for Claude Enterprise organizations only.